**Trash can icon in "Update organization email domains"**

The trash can icon in the "Update organization email domains" modal removes an allowed email domain from a Claude Team or Enterprise organization. It sits to the right of the domain, and Owners are the ones who use it. This is the same modal used for adding domains, which Owners of organizations not using domain capture open with "Add or edit domains" under Domains.